**New to Claude Code: when I resume an earlier session, does it have to reprocess everything from scratch?**

It depends on what changed and how long you've been away. Prompt caching lets the API reuse the prefix, which is the start of a request that matches recently processed content exactly. On resume, the next request reads from the cache any part of its prefix that meets two conditions: it is unchanged, and it is still inside the cache lifetime. That lifetime is five minutes or one hour of inactivity, depending on the time to live in effect. Content that fails either condition gets processed again.